**Get Project Tags and Update Project Tags**

Get Project Tags and Update Project Tags are the two Claude Admin API endpoints that act on the tags of a single project. The first reads the project's tags. The second sets tags and also removes them. Both are part of the project tags beta, share one path under `https://api.anthropic.com/v1/organizations/apps`, and differ in HTTP method:

```
GET  /projects/{claude_project_id}/tags
POST /projects/{claude_project_id}/tags
```